A comparison of Claude effort levels comes out distorted if the levels are switched inside one session. The cause is prompt caching, which cuts the cost of repeated context: a mid-session change to top-level effort invalidates that cache. To get clean numbers from an effort sweep, a developer testing `low`, `medium`, and `high`, for example, gives each of those levels a session of its own.